A Go service marks essays for a night school, one class after another. Once a class is finished, the developer wants the conversation condensed right then, before Claude opens the next stack.

Compaction on demand fits: the tool runner (beta) in the Claude SDKs has a helper that makes it compact the conversation before its next turn, at a moment you choose. The name varies by language:

| SDK | Helper |
|---|---|
| Python | `compact_before_next_turn()` |
| Ruby | `compact_before_next_turn` |
| TypeScript, Java, PHP | `compactBeforeNextTurn()` |
| C#, Go | `CompactBeforeNextTurn()` |

The Go service calls `CompactBeforeNextTurn()` on its runner after the last essay of each class. Two conditions apply. The call needs a beta header, and it doesn't work while the runner's `context_management` parameter holds a `compact_20260112` entry, the setting for automatic compaction at a token threshold.